Tool use carries over under server-side fallback, the Claude API beta that retries a refusal on another model: the fallback model can call tools just as the requested model can. The limit concerns streams. While a tool-use block is still open, whether for a client tool, a server tool or an MCP tool, a refusal isn't retried. The API returns it, and the open block's input can be cut off. The refusal can still include a token for a retry of your own. A non-streaming request without a schema does get retried at this point.